Yoni Assia, CEO of etoro, sees the company's rebuild with Claude as a beginning. In Anthropic's etoro case study he said: "Claude is changing more than how quickly we write code." He continued: "It is changing how quickly we can learn, build and turn an idea into something real for our users." The rebuild he refers to took place in 2026, when the trading and investing company replaced its mobile app largely with Claude.